# Worked example: two messages on the first day with Claude Code and GitHub Enterprise Server

Priya is an Owner of a Claude organization on the Enterprise plan. She has just connected Claude Code to the company's GitHub Enterprise Server (GHES) instance, the GitHub installation that the company hosts itself at `github.example.com`. Two messages come up that day.

**The first message appears when she tests the connection:**

```
Connection test passed, but a second test could not run.
```

The fix for this wording is to try again in a few minutes. Priya waits, returns to **Organization settings > Git providers**, opens the **More options** menu on the GHES connection, and chooses **Test connection** to repeat the check.

**The second message reaches Marco, a developer, when he starts a session from his terminal:**

```bash
claude --cloud
```

The session start fails with this text:

```
Unable to get organization UUID
```

The error means that Claude Code could not read a claude.ai organization from Marco's credentials, so the fix lies with his sign-in. In Claude Code he runs:

```
/login
```

He signs in with the account that belongs to the company's Enterprise organization. An account in a Team organization would be the right choice for a company on the Team plan. Those two plans, Team and Enterprise, are the only ones that include GHES support, which is why the choice of account matters. With the organization account signed in, Marco starts his session again.